**The text extractor drops everything that matters**

An appliance repair marketplace feeds product spec sheets to Claude after running them through a text-extraction library. Wiring illustrations vanish, performance charts become stray numbers, and tables of part sizes collapse into a single jumbled line. Answers about those parts of the sheets are poor as a result.

PDF support on Claude Platform removes the need for that step. You send the PDF itself to Claude, and Claude can read the text, pictures, charts and tables in it. The developer takes the extraction library out of the pipeline and passes the original spec sheet along with the technician's question. Claude then has access to the illustration, the chart and the table as they appear in the document, rather than to the fragment that survived extraction.